**Where did this week's usage go?**

Kenji, a graduate student on a Pro plan, notices his Claude Code usage climbing faster than his workload explains. He recently added a literature-review plugin and an MCP server, and he has been turning them off one at a time to guess the culprit.

The `/usage` command gives him the split without the experiment. He runs it at the Claude Code prompt in a session on his own machine:

```text
/usage
```

On a Pro, Max, Ultra, Team, or Enterprise plan, the `/usage` breakdown attributes recent usage to skills, subagents, plugins, and MCP servers. Each one appears as a share of the total. Kenji can compare the plugin's share with the MCP server's share and decide which one deserves a closer look.